`limited` networking combined with `allow_package_managers` set to true gives code in a Claude Managed Agents (beta) sandbox access to public package registries and code hosts. Both values belong to the `networking` object in the `config` of an environment, which is the definition of the sandbox where the agent runs. In Python:

```python
config={
    "type": "cloud",
    "networking": {"type": "limited", "allow_package_managers": True},
}
```

This `config` is passed to `client.beta.environments.create`.